CMEK attachment in Claude is permanent. CMEK, short for customer-managed encryption keys, lets a customer protect Claude data with a key held in its own key management service (KMS). After that key is attached to a workspace, or added to the organization on Claude Enterprise, the workspace or organization stays bound to it. The key can't be removed or replaced, a different key can't be substituted, and the workspace or organization can't return to having no key.